**Allowed `*.svc.ms`, and Claude still can't read Word or PowerPoint files. What next?**

*I'm the network admin. The wildcard is in place, yet the local Microsoft 365 connector in Claude Desktop on 3P still fails on these files while search, mail, calendar, and Teams work.*

Go to the firewall's or proxy's log, find the host that is being blocked, and allow that host. This symptom comes from a firewall or proxy blocking the host that serves the PDF version of the file. Allowing `*.svc.ms` is the first fix, and the log shows what else is being stopped when that isn't enough. If your configuration sets `egressProxyPacUrl`, whose script names the proxy to use for a host, also consider a failure at that pinned proxy.